Everyday decisions in the Model Context Protocol (MCP) project stay with the people closest to them: Maintainers, Working Group Leads and Interest Group Facilitators, each within scope. A spec change, the approval of a Maintainer, an escalated question or a cross-cutting issue brings in the Core Maintainers. Only a contested governance decision, or a failure of Core Maintainers to agree, calls for the Lead Maintainer. This split of authority is laid out in SEP-2148, the MCP Contributor Ladder (created 2026-01-15).